**I was going through the research-agent demo, which has all these different agents, and got curious. When I ask it to summarize, which one is meant to handle the formatting? My guess was the Data Analyst.**

The Data Analyst isn't the one named. The `/summarize` command in the research-agent demo of anthropics/claude-agent-sdk-demos ends with the line "Use the report-writer subagent for professional formatting." A subagent is one of the specialized agents the demo's Lead Agent delegates work to. The Data Analyst extracts metrics and generates charts, while the Report Writer is the subagent that produces the demo's reports. For `/summarize`, Claude is instructed to use report-writer to format the summary files, `executive_summary_[timestamp].txt` and `detailed_findings_[timestamp].txt`, in `files/reports/`.